Marcus, a contractor on a shared web project, keeps editing the team's Claude Code settings to suit himself and then reverting the change before every commit. Twice he forgot, and his tweaks landed in a pull request.

Claude Code provides `settings.local.json` for keeping personal overrides out of git. Marcus moves his tweaks to `.claude/settings.local.json`, which uses the same JSON format as `settings.json` and holds his personal settings for this project. The team's `.claude/settings.json` stays untouched.

The file is project-only, so it has no global version, and it is not meant to be committed. It gets gitignored when Claude Code saves a setting to it. If Marcus creates the file by hand, he should check that it stays out of his commits.